**Tutorial: measuring a math tutor's follow-up question on Claude Opus 5.6**

A tutoring app stores each exchange, including the model's thinking blocks, which hold its reasoning. When a student asks a follow-up, the app can learn the size of the next request from the Claude API's token counting endpoint. This tutorial uses the Anthropic Python SDK.

First, assemble the history: the student's question, the assistant turn, and the new message. The assistant `content` is a list with a `thinking` block, whose fields are `thinking` and `signature`, followed by a `text` block. Then pass the history along with the `thinking` setting.

```python
import anthropic

client = anthropic.Anthropic()

history = [
    {
        "role": "user",
        "content": "Are there an infinite number of prime numbers such that n mod 4 == 3?",
    },
    {
        "role": "assistant",
        "content": [
            {
                "type": "thinking",
                "thinking": "This is a nice number theory question. Let's think about it step by step...",
                "signature": "EuYBCkQYAiJAgCs1le6/Pol5Z4/JMomVOouGrWdhYNsH3ukzUECbB6iWrSQtsQuRHJID6lWV...",
            },
            {
                "type": "text",
                "text": "Yes, there are infinitely many prime numbers p such that p mod 4 = 3...",
            },
        ],
    },
    {"role": "user", "content": "Can you write a formal proof?"},
]

response = client.messages.count_tokens(
    model="claude-opus-5-6",
    thinking={"type": "adaptive"},
    messages=history,
)

print(response.json())
```

The output looks like `{ "input_tokens": 88 }`.

Next, interpret the number. The thinking block here belongs to a previous assistant turn, and models handle such blocks in one of two ways. Where a model keeps all prior turns, earlier thinking is part of the input total. Where a model keeps only the last turn, the API removes earlier thinking and the total excludes it. Thinking in the current assistant turn is counted in both cases.

Finally, store the model ID beside the result. The endpoint tokenizes with whichever `model` the request names, so the same history can return another value on a model with a different tokenizer.